# Worked example: interpreting one plugin marketplace entry

An administrator at a Claude Enterprise organization is building a report from List Plugin Marketplaces (`GET /v1/organizations/plugin_marketplaces`) in the Claude Plugins API, which only Enterprise organizations can use. She starts from part of the endpoint's sample entry:

```json
{
  "id": "marketplace_01HxQ3v9KpZ2mTn8RwLc4Ys7",
  "created_at": "2026-03-14T09:26:53.589793Z",
  "default_installation_preference": "auto_install",
  "last_sync_ended_at": "2026-03-14T09:26:53.589793Z",
  "last_sync_read_sha": "9fceb02d0ae598e95dc970b74767f19372d61af8",
  "name": "engineering-tools",
  "owner": { "type": "organization" },
  "source": "directory"
}
```

**Identifier column.** The `id` starts with `marketplace_`, the prefix on every plugin marketplace ID.

**Ownership column.** Because `owner` is `{"type": "organization"}`, the `engineering-tools` marketplace belongs to the organization rather than to one member. Its `default_installation_preference` of `auto_install` applies to each Plugin in it that has no setting of its own.

**Synchronization columns.** She parses `created_at` and `last_sync_ended_at` as RFC 3339 timestamps and stores `last_sync_read_sha` as a commit SHA. The two `last_sync_` columns must allow empty cells, since both fields are null when a marketplace is not synchronized from a repository.

**Origin column.** The sample's `"source": "directory"` is not a value she will receive. `directory` denotes Anthropic's own catalog, which this endpoint never lists. Her report groups entries as uploaded (`manual`) or synchronized from Git (`github`, `gitlab`, `public_git`). She adds an "other" group too, because the API returns a value it does not yet name exactly as stored.